Meeting Automation, in the `zoom-general` skill of the partner-built Zoom plugin for Claude (in Anthropic's knowledge-work-plugins repository), means scheduling, updating and deleting Zoom meetings programmatically. It needs only the `zoom-rest-api` skill. Two larger scenarios need `zoom-rest-api`, `zoom-oauth` and `zoom-webhooks` together. One is Meeting + Webhooks + OAuth Refresh, which creates a meeting, processes real-time updates and refreshes OAuth tokens safely in one design. The other is High-Volume Meeting Platform, which covers distributed meeting creation and event processing with retries, queues and reconciliation.